Nkechi supports a research lab whose workstations run Linux. She has built a Claude Desktop configuration for third-party inference and notices that the macOS profile and the Windows policy file are meant for other platforms.

The option for her is **JSON config**, in the **Export** menu of Claude Desktop's in-app configuration window. It has four uses:

- the Linux configuration file, which is Nkechi's case
- the response body for a bootstrap server, which supplies the configuration to the app
- a file to import into the Enterprise Admin Console
- a file that a user loads with **Import configuration…** on a device without MDM (mobile device management)

The exported file holds the API key in plain text, so Nkechi handles it exactly as she handles the key itself.